# A Session Traced Step by Step: Summarizing Three Long Reports

The trace below follows one multiagent session in Claude Managed Agents (beta). A user has placed three long annual reports in the session's container and wants a comparison. The coordinator is the agent that can delegate, and the subagents are the agents it delegates to.

**1. The request arrives.** The coordinator sees three pieces of reading that do not depend on each other and assigns one report to each of three subagents, all within the current session.

**2. Three threads open.** A thread is a context-isolated event stream. Each one begins with a fresh context window and builds its own conversation history. The model, system prompt, tools, MCP servers and skills in a thread are those in that subagent's own config.

**3. The reading happens in parallel.** The threads run side by side in the same container. Because every agent in the session shares that container and its filesystem, the three reports are available to all of them.

**4. Reports return.** What comes back to the coordinator from each thread is the subagent's report and nothing more. The pages of text that the subagents read stay in their threads, which keeps the coordinator's context small.

**5. A gap turns up.** The summary of the second report omits the revenue breakdown. Threads are persistent, so the coordinator sends a follow-up to the same subagent it called earlier. That subagent still has its previous turns, including its first pass over the report, and continues from there.

**6. The coordinator combines the findings** into the comparison that the user asked for.